Marek's security team chats with Claude on a Team plan, but its malware-analysis scripts call the API through Claude Console. He plans to get verified once on the chat side and expects the scripts to benefit too. That plan fails, because approval in Anthropic's Cyber Verification Program (CVP) belongs to the organization that applied and doesn't carry over to your other organizations. A Claude account and a Claude Console account are separate organizations, even for the same people. Marek should work out where the security work will run and apply from that organization. For the scripts, that is the Claude Console organization, which needs billing set up and whose application comes from an Admin. The choice also affects tiers: Team plans are eligible for Defense Access, while Claude Console organizations can apply for any tier.